Solar installers use an agent that sometimes answers a quick question about a panel's wattage and sometimes designs a whole roof layout across many tool calls. The developer has been hand-writing rules that guess, from keywords, which requests deserve deeper reasoning.

Adaptive thinking lets Claude make that decision. When it is on, Claude determines when to think and how much reasoning each request needs. Claude 4.6 and later models and Claude Mythos Preview support it, and this request setting turns it on:

```text
thinking: {type: "adaptive"}
```

It suits agentic work such as multistep tool use, complex coding and long-horizon agent loops, which describes the roof-design jobs well. Claude reasons more on complex queries and at higher effort levels, and it can answer easier ones directly, though how often it does so varies by model. `max_tokens` needs room for the thinking, since it caps thinking and response text together.